**I'm setting up a self-hosted Claude Managed Agents server. Can I paste my credentials into the YAML config so everything lives in one place?**

No. A self-hosted Claude Managed Agents server takes its configuration from two separate places. Settings come from a single YAML file, and credentials come from the server's environment. A credential never belongs in that settings file.

There are two ways for the server to obtain credentials: it reads them from environment variables, or it uses the identity that your cloud attaches to the host it runs on. In practice, something like the listening address, `server.addr`, goes in the YAML file, while a credential reaches the server as a variable or through the host's cloud identity.